A misspelled Claude Enterprise group name can be corrected from Python without deleting and recreating the group. This works for groups the enterprise created directly; one provisioned by an identity provider (`source_type: "scim"`) rejects the rename with 400. Nothing other than the name can be edited by this request, and the Enterprise Admin API key has to hold the `write:rbac_groups` scope. The Python SDK method is `rbac_groups.update`:

```python
client = anthropic.Anthropic()

client.beta.organization.rbac_groups.update(
    "rbac_group_01UvWxYzAbCdEfGhIjKlMn", name="Engineering"
)
```